Over lunch, Daniela's MacBook went to sleep. She is a mobile developer who had been using it as a test host for her company's Claude Code cloud sessions, and after waking it she finds the process gone and a `[runner:fatal]` line in its log.

Her setup is a Claude Code self-hosted environment, in public beta on Team and Enterprise plans, and the process is its runner, which polls Anthropic for work and executes sessions. A runner that loses contact with Anthropic for a while, for example because the host sleeps, can exit when it next reaches Anthropic. The `[runner:fatal]` line then carries either `runner record gone server-side` or `poll auth failed`.

Daniela starts `claude self-hosted-runner` again with her earlier options. `poll auth failed` also appears when the environment secret a runner started with has been revoked; that case requires the new secret.